**Trusted Devices without a platform authenticator**

Trusted Devices, which verifies devices for Claude Code Remote Control, also works for members whose computer has no platform authenticator, meaning no Face ID, Touch ID, or Windows Hello. In Claude Desktop, those members sign in again when prompted. In a browser they have two options: sign in again, or use a hardware security key that they already added as a passkey on their account.